# Slack × Claude Managed Agents: the cookbooks version and the quickstarts version compared

The Slack × Claude Managed Agents app, an example built on Anthropic's hosted runtime for stateful, tool-using agents, has existed in two GitHub repositories. It left anthropics/claude-cookbooks and is now found in the Claude Quickstarts repository. The table sets the old and current versions side by side.

| | Old version | Current version |
|---|---|---|
| Repository | `anthropics/claude-cookbooks` | `anthropics/claude-quickstarts` |
| Directory | `managed_agents/slack` | `managed-agents/slack` |
| Setup | `bun run setup` | `./agents/setup.sh` and the `ant` CLI |
| Anthropic webhook route | `/cma-webhook` | `/managed-agents/webhook` |
| Configuration file | `.env.local` | `.env` |

In Claude Managed Agents, an agent runs inside a sandboxed environment, and both are defined once and then used in sessions. The current app keeps those two definitions in YAML files at `agents/slack-assistant/*.yaml`. The script `./agents/setup.sh` and the `ant` CLI, a command-line tool, create the agent and environment. The `bun run setup` command is no longer part of the app.

The configuration row is easy to overlook because the two file names are so alike. The claude-quickstarts version reads its configuration from `.env`, while `.env.local` was the file that the claude-cookbooks version used.

The webhook row calls for a change outside the repository: a person who set up the old version updates the endpoint URL in Claude Console → Manage → Webhooks.